How do you know that a model will work with zero data retention (ZDR) in your Amazon Bedrock account before you touch the retention mode? For each model other than Claude Fable, send AWS's "Check a model's effective mode and allowed modes" request to the `bedrock-mantle` endpoint and look for the mode `none` in the answer. Suppose you offer ZDR to end customers on two models and only one result shows `none`. In that case, keep the current mode and bring the other model to your Anthropic account team. The part of the result that settles the question is `allowed_modes`.